Engineers at a farm-sensor startup use different Linux distributions, and one of them has been hand-editing `openssl.cnf` so that a certificate authority comes out right on his laptop. He needs that authority to connect Claude to an in-cluster MCP server.

For a manual deployment (`setup.enabled: false`) of the Anthropic Helm chart for MCP tunnels, in research preview on Claude Platform, he can state the extensions on the command line. Spelled out this way, the self-signed CA meets the tunnel's certificate requirements whatever the distribution's `openssl.cnf` defaults are. OpenSSL 1.1.1 or later is needed.

```bash
mkdir -p mcp-tunnel/data
cd mcp-tunnel
openssl req -x509 -newkey rsa:2048 -nodes \
  -keyout data/ca.key -out data/ca.crt \
  -days 3650 -subj "/CN=mcp-tunnel-ca" \
  -addext "basicConstraints=critical,CA:TRUE" \
  -addext "keyUsage=critical,keyCertSign,cRLSign" \
  -addext "subjectKeyIdentifier=hash"
```

The result is a 2048-bit RSA CA valid for 3650 days, with the certificate in `data/ca.crt` and the private key in `data/ca.key`.